A beekeeping supply shop's part-time programmer runs a hive-care advice agent on self-hosted Claude Managed Agents, using the Docker Compose development stack. She would like a browser view of her sessions but has no company login system to connect.

The server includes a console, and that console needs single sign-on. For a trial, the release ships a mock sign-in provider, which she enables by restarting the stack from her `docker compose` terminal. Port 8080 on her machine has to be free first.

```bash
export COMPOSE_FILE=docker-compose.yml:docker-compose.oidc.yml
docker compose up --build -d
```

This step is optional, since chatting from the terminal with the `ant` CLI works without it. The mock provider belongs with throwaway data only, because anyone who reaches it gets an administrator's token. That includes sandbox containers on Docker Desktop, and machines on her network under some Docker Engine releases before 28.3.3.